**Worked example: forecasting the bill for 10,000 coding attempts**

An engineering manager expects an agent on the Claude API to make 10,000 repository-task attempts a month and wants a first forecast before measuring her own workload. She borrows per-attempt costs from Anthropic's internal agentic-coding benchmark (370 repository tasks, graded by each repository's tests) and multiplies. Effort, the second column, is the setting that trades cost for intelligence.

| Model | Effort | Solved | Per attempt (USD) | × 10,000 |
| --- | --- | --- | --- | --- |
| Claude Sonnet 5.5 | `medium` | 62.7% | $0.16 | $1,600 |
| Claude Sonnet 5.5 | `high` (default) | 77.8% | $0.33 | $3,300 |
| Claude Opus 5.5 | `low` | 74.8% | $0.35 | $3,500 |
| Claude Opus 5.5 | `medium` (default) | 86.6% | $0.84 | $8,400 |
| Claude Opus 5.5 | `high` | 88.4% | $1.38 | $13,800 |
| Claude Opus 5.5 | `xhigh` | 91.1% | $4.11 | $41,100 |

The Opus 5.5 runs date from September 19 to 20, 2026, with five attempts per task at `medium` and `high` and one at `low` and `xhigh`. Sonnet 5.5 ran on September 24, 2026, once per task.

Two comparisons stand out. Default against default, Sonnet 5.5 trailed Opus 5.5 by about 9 points at about two fifths of the cost. Dropping Sonnet 5.5 from `high` to `medium` brought the cost to about 48% and gave up about 15 points.

Her forecast inherits the benchmark's pricing method. Costs follow how a customer's organization is metered, at list prices: in each agent-loop request, the prior prompt is counted as a cache read and the new tokens as a 5-minute cache write. The last column therefore assumes an agent that uses prompt caching in that way.